**Q: We have a pile of GitLab issues and I'm curious how much Claude can take off our plate. If I just describe what I want, will it write the change? And will it ignore our conventions?**

With Claude Code for GitLab CI/CD, which is in beta, you describe what you need and Claude proposes a complete merge request (MR) containing the changes and an explanation. An issue can become working code with a single command or mention, for example this issue comment once mention-driven triggers are set up:

```text
@claude implement this feature based on the issue description
```

As for conventions, Claude Code is project-aware. It follows the guidelines in your project's `CLAUDE.md` file as well as the code patterns already in the repository.